**Append-only forms: add at the tail, never write into the head**

Append-only forms are ways to change a Claude API conversation without altering anything already sent. They keep earlier `thinking` blocks valid on models with preserved thinking: Claude Fable 5.2, Claude Mythos 5.2, Claude Fable 5.1, Claude Mythos 5.1, Opus 5.5+, Sonnet 5.5+ and Claude Haiku 5.5. Accidental history edits are removed, and deliberate ones are converted to these forms. All of them share one principle: the transcript is the source of truth, and everything the model needs to know later is added at the tail, never written into the head.